**Claude Code gave me "Issuer mismatch in authorization response" when I signed in to a third-party MCP server. Which setting on my machine do I correct?**

The real fix is on the server's side. Start by retrying the sign-in from `/mcp` in Claude Code. If the same error comes back, report it to whoever operates the server. The authorization server publishes an issuer in its OAuth metadata, and it has to return that same issuer in the `iss` parameter when it redirects back to Claude Code after the browser sign-in. The error text lists the metadata's issuer as `expected` and the redirect's value as `received`, which shows the operator where the two differ.